A team whose Python service should send its requests under Claude API version `2026-10-21` has to change which release of Anthropic's Python client it runs. Moving between minor releases of an older major version does not get there, because this client ties the API version to its own major version. The first release that uses `2026-10-21` is 2.0.0 of the Anthropic Python SDK, so the required step is an upgrade of the `anthropic` package to major version 2. Anthropic's guide "Migrating to API version 2026-10-21" explains how to upgrade.